Roots, the Model Context Protocol (MCP) feature that gives servers informational guidance about directories or files, was deprecated by SEP-2577 (created 2026-04-14), partly because other mechanisms cover the same need. The proposal names four ways to provide working-directory context to an MCP server: tool parameters, resource URIs, server configuration and environment variables. It describes all four as more explicit than Roots.